Each time a new AI model comes out, Kwame reads its published scores and still can't tell whether it would interpret his assay results any better than the one he uses now.

AI Fluency for Scientists, a beta course on Claude Academy, addresses this in its section "Set benchmarks for the progress that matters to you." New models appear often, and their public scores say little about any one scientist's work. The section gives learners a repeatable way to measure whether AI is improving at the tasks they care about, and has them decide in advance what they will do when it is. Kwame would end up with his own five-task benchmark, so that when a model is released he can tell in minutes whether it is better at his work.